Versioning for custom Agent Skills on the Claude API works by complete snapshots rather than deltas. Each new version consists only of the files sent in that upload, so the Skill's full file set goes up every time and anything omitted is not carried over from the earlier version. There is also a naming rule: the `name` declared in the new version's `SKILL.md`, the file whose YAML frontmatter describes the Skill, must match the name the Skill already has.